**Q: I've built Zoom integrations for a while, and I believe desk phone hardware management, firmware included, sits under `phone:master` for sub accounts. Can you confirm?**

Confirmed. Zoom's classic OAuth scope `phone:master` is associated with device-management APIs in the scope reference of the partner-built Zoom plugin in Anthropic's knowledge-work-plugins repository. The device APIs include Add a device, List devices, Sync deskphones and List Smartphones. Firmware is covered by List updatable firmwares and the firmware update rule APIs, for example Add a firmware update rule and Delete firmware update rule. Provision templates appear through Add a provision template and Update provision template of a device. Line keys are handled by Get line key position and settings information and Batch update line key position and settings information.